Listeners, in the email-agent demo of the anthropics/claude-agent-sdk-demos repository, are TypeScript files that respond to email events. Each listener receives a `context` object, and through it the listener can spawn a Claude subagent on demand by calling `context.callAgent()`. The subagent can return structured output that informs what the listener does next. In the demo's Finance Email Labeler example, the `callAgent()` path is commented as applying "when callAgent is implemented".